Mei is writing the first request for a budgeting assistant on Claude Opus 5. Some user questions are trivial and some need careful working-out, so she has started a spreadsheet to estimate how many tokens of reasoning each kind of question should be allowed.

She can drop the spreadsheet. Extended thinking, the feature that lets Claude reason step by step before answering, is adaptive on Claude Opus 5 and on by default. There is no token budget to pick, because Claude decides dynamically when to think and how much. In the Python SDK, the thinking setting in `client.messages.create` contains no number at all:

```python
thinking={"type": "adaptive", "display": "summarized"}
```

The `"display": "summarized"` part returns the reasoning text. If Mei wants to influence depth, she uses the `effort` parameter inside `output_config`, which defaults to `high`.